**Q: New to Claude Managed Agents here. Once my agent is launched with launch-your-agent, how do I tell it to start, redirect it or stop it, and where can I watch what it's doing?**

All of that happens through events. In the launch-your-agent skill's mapping of Claude Managed Agents, events cover kickoff, steering, interrupts and confirmations, and they are sent to a session with this call:

```
POST /sessions/:id/events
```

Progress is watched through an SSE stream. In the skill's build kit, events land in `kickoff.json` and the watch part of `LAUNCH.md`. The skill's overview page, `agent-overview.html`, has no card for events, because the skill leaves the live view in the Console.